If Claude can't run code or create a file in a conversation, the type of chat may be the reason. Under the unified Claude experience, where chat and Claude Cowork are combined instead of appearing as two options in the message box, both actions are unavailable in one kind of conversation: the incognito chat.